`configs` is a constructor option of the computer toolset in the Anthropic Python SDK. The toolset, `computer_toolset_20260801`, is a single `tools[]` entry that gives the model desktop tools such as `screenshot`, `left_click` and `zoom`, and you implement it by subclassing the beta class `BetaAbstractComputerToolset20260801`. Passing `configs` a tool name mapped to `{"enabled": False}` turns that one tool off.

```py
from anthropic.tools.computer import BetaAbstractComputerToolset20260801

class MyDesktop(BetaAbstractComputerToolset20260801):
    def __init__(self, backend, **options):
        super().__init__(**options)
        self.backend = backend

desktop = MyDesktop(backend, configs={"zoom": {"enabled": False}})
```

The call above disables `zoom`.